An associate at a private equity fund has to answer the same handful of questions for hundreds of company documents, and her vice president will want to see where every answer came from. Hebbia's Matrix product is built for this kind of job. She writes her request in plain language, and Hebbia's meta-prompting turns that request into prompts. Claude then runs each step of the analysis across hundreds of documents. Every answer lands in its own cell on a grid. Because results are separated cell by cell, the grid offers transparency, traceability and steerability. The material a banker or investor works through can include a company's public filings, its credit agreements, internal documents and structured data such as information from a CRM.